**Steady traffic keeps a cached prompt available**

A help app caches its long system prompt through the Claude API using default settings. One request writes the cache at 9:00, and identical system prompts arrive at 9:04, 9:08 and 9:12. All three later requests read the cache, since each starts within five minutes of the start of the previous one and every read resets the clock. After a gap longer than five minutes, the following request would have to write the system prompt again. This is the five-minute expiry of prompt caching.